**Reading a local session's transcript**

The transcript of a single local session can be read through Anthropic's Compliance API, with the oldest messages coming first by default. Here a local session means one that a user, signed in with their organization account, ran in a Claude app on their own computer. The path is the session's own path with `/messages` added after the `{local_session_id}` placeholder:

```
GET /v1/compliance/apps/sessions/local/{local_session_id}/messages
```